**A call to the Anthropic API about every 30 seconds**

A call to the Anthropic API roughly every 30 seconds, carrying details such as a version and a random ID, is the heartbeat of a Claude Tag self-hosted Agent Proxy, the public beta proxy for a self-hosted environment's outbound traffic. Three other calls originate with the proxy: using its Agent Proxy key to obtain short-lived tokens, obtaining Anthropic API tokens for runners and sessions, and fetching the certificate authority (CA) certificate for the GitHub relay. While running, it contacts no further Anthropic address for itself and transmits no telemetry.